**I'm filing an access request with our Anthropic org admin before I hook up our Kubernetes workloads. What exactly should I ask to be allowed to create?**

Ask for permission to create three kinds of resource in the Claude Console for your Anthropic organization. Workload Identity Federation for the Claude API needs all of them:

- A **federation issuer**, which registers your cluster's issuer URL and how its token signatures are validated.
- A **service account**, the Anthropic-side identity (`svac_...`) that the workload maps to. It is separate from the pod's Kubernetes service account.
- A **federation rule**, which matches the pod's token and points it at that service account.

Make sure the request names all three, since the person doing the setup creates each one.